**The per-minute grant cap for an organization**

Anthropic's cap on workload authorization grants counts how many grants it signs for one organization each minute. A grant is the signed JWT exchanged for an MCP server access token when an agent uses a `wag` credential in Claude Managed Agents, where the feature is in beta. Once an organization goes over the cap, any call that needs a new token fails until the next minute.